Lena's Go research assistant for a museum archive holds very long conversations. She trims old material with home-made code, including a routine that strips out Claude's earlier thinking, and she would like to give the assistant skills for cataloguing work. Her library version dates from early September 2025.

The Anthropic Go SDK (anthropic-sdk-go) covered these needs in three releases that autumn. Version 1.13.0 (2025-09-29) added context management features. Version 1.15.0 (2025-10-28) added support for agent skills. Version 1.16.0 (2025-10-29) added the ability to clear thinking in context management.

The order decides her upgrade target. Version 1.13.0 has context management but not the clearing of thinking, and 1.15.0 adds agent skills but still lacks it. To retire her thinking-stripping routine and use agent skills too, Lena needs 1.16.0 or later.